**Q: What was Aura Intelligence working on next when Anthropic wrote up its Claude case study?**

At the time of the case study, Aura Intelligence was launching APIs with major high-frequency trading hedge funds and developing new sentiment analysis capabilities. The company, which uses Claude in Amazon Bedrock for workforce analytics, also had a goal for its reports. Technical leader Setareh Lotfi stated it this way: "We want to automate these reports and ensure people can access insights as quickly as opening their email, rather than building reports from scratch." Lotfi's remark described something Aura wanted to achieve, while the API launches and sentiment analysis development were described as under way.